**Q: My Claude support bot has a quoting tool with several required inputs. How can the prompt show collecting them from the customer first?**

Write a sample interaction that does it. In Anthropic's Acme Insurance chatbot (Python, Claude API), the `get_quote` tool's input schema declares:

```python
"required": ["make", "model", "year", "mileage", "driver_age"],
```

The matching sample has a customer ask for a car insurance quote, and the assistant replies with four questions covering those five inputs:

```text
1. What is the make and model of your vehicle?
2. What year was it manufactured?
3. Approximately how many miles have you driven?
4. What is the age of the primary driver?
```

It ends by telling the customer that, once they supply the answers, it will use the quoting tool to produce a personalized quote.